**Q: I know our win rate and sales cycle cold. What I can't tell is whether they're good for a SaaS company our size. Can Claude supply that outside view?**

Enable Research in Claude.ai and ask for market context. With Research turned on, Claude can compare your internal sales data with current market intelligence, which is what benchmarking needs. If your CRM is connected, a single prompt can cover both halves:

> Pull my metrics, then research industry benchmarks for SaaS companies our size. How do we compare on win rate and sales cycle?

Your own figures come from the CRM connector, the benchmarks come from Research, and Claude compares the two.